**Q: I thought a Claude Code login stuck around until I logged out. On Claude for Government it asked me to sign in again. How long does a sign-in last?**

It has a fixed ceiling of 30 days, and it can end sooner. A Claude Code sign-in to Claude for Government lasts until your organization's Session idle timeout or Maximum session length is reached. It also ends when your account is deactivated or an administrator signs you out. Starting a new Claude Code sign-in while you have six active ends the one closest to expiring.

When a sign-in ends, Claude Code asks you to sign in again. Enter `/login` at the Claude Code prompt to do that. Claude Code is in early access in Claude for Government.